**Q: I'm new to RAG. In the Claude plus MongoDB example, what happens between someone typing a question and the matching articles coming back?**

One Python function handles that retrieval in the March 2024 Claude Cookbook tutorial "How to build a RAG system using Claude and MongoDB": `vector_search(user_query, collection)`. It first passes the query string to `get_embedding`, the tutorial's helper that uses a VoyageAI model to turn text into a vector. Next it builds a MongoDB aggregation pipeline with two stages: `$vectorSearch` performs the similarity search, and `$project` formats the results. With that list of stages stored in `pipeline`, the function ends like this:

```python
results = collection.aggregate(pipeline)
return list(results)
```

PyMongo's `aggregate` returns a cursor, which the function converts into a list of matching documents.